`./cma-server-admin login`, followed by a server URL, is the command each developer runs to sign in to a self-hosted Claude Managed Agents server from a terminal. It is run from the top of the extracted archive:

```bash
./cma-server-admin login https://cma.example.com
```

The URL has to begin with `https://`. The exception is an `http://` URL whose host is `localhost`, `127.0.0.1`, or `::1`. If the administrator registered a redirect URI other than `http://127.0.0.1/callback`, the developer adds the flag that goes with it.